**Tracing why requests land in an unexpected Google Cloud project**

When calls to Claude Models on Google Cloud (Anthropic managed) use a project you didn't intend, work out which source the beta SDK client read. Application Default Credentials supplies the project only as a last resort, and only if the credential type carries one. `GOOGLE_CLOUD_PROJECT` outranks it, and `ANTHROPIC_GOOGLE_CLOUD_PROJECT` outranks that. A value given at client creation beats all three: `project` in Python, `GoogleCloudClientOptions.Project` in C#, `Project` in Go, or `.project()` in Rust and Java.